**Q: S&P Global doesn't seem to know some AI startups by the names everyone uses. Does the funding-digest skill have a mapping?**

It does. Some well-known brand names don't match S&P Global's legal entity names, so the skill's Sector Seed Companies Reference in anthropics/financial-services includes an alias table. It pairs each brand with its legal name and `company_id`:

| Brand name | S&P Global legal name | company_id |
|---|---|---|
| Together AI | Together Computer, Inc. | C_1860042219 |
| Character.ai | Character Technologies, Inc. | C_1829047235 |
| Runway ML | Runway AI, Inc. | C_633706980 |
| Adept AI | Adept AI Labs Inc. | C_1780739313 |
| xAI | X.AI LLC | C_1863863313 |

The alias is for cases where the brand name returns empty results from `get_info_from_identifiers`.